**`allowManagedHooksOnly` and marketplace `headersHelper` commands**

Besides restricting hooks, the Claude Code managed setting `allowManagedHooksOnly` blocks the `headersHelper` commands of plugin marketplaces when it is `true`. The block has two exceptions. It is lifted when `disableCommandPluginSources` is explicitly set to `false`, and it does not apply to a marketplace that managed settings themselves declare. This behavior requires Claude Code v2.1.238 or later.

```json
{
  "allowManagedHooksOnly": true
}
```